Service accounts, identified by IDs that begin with `svac_`, give software a name of its own inside an Anthropic organization. Each one is a non-human identity defined at the organization level. It is the principal that a service account key acts as, and also the principal behind a federated token obtained through Workload Identity Federation for the Claude API. A human user has sign-in details, but a service account has no email, no password, and no Claude Console login.